**Shrinking a presentation before big edits**

Large pictures and media make a PowerPoint presentation larger, so reduce them ahead of any large request to Claude for M365. Begin by saving a copy: once cropped picture areas are deleted or editing data is discarded, there is no way to undo it. For images, clear the "Apply only to this picture" option when you use Picture Format, Compress Pictures. For audio and video, PowerPoint on Windows offers File, Info, Compress Media.